The agent's model configuration is the place where Claude Managed Agents accepts `inference_geo`, the data residency setting for where model inference runs. Putting `"us"` or `"global"` there pins the geography that serves model requests for sessions running that agent. An agent whose configuration has no pin follows the workspace's default inference geo on each request. This works with supported models on the Claude API and Claude Platform on AWS, the two platforms that list data residency for Managed Agents.